**Q: As an engineering director, I'd like to know how agentic coding changes what my developers do, and whether the fastest rollout wins.**

Anthropic addresses both points in "How to scale agentic coding across your engineering organization." On the first, it says agentic coding shifts software development from writing every line to guiding implementation. Agentic coding tools, Claude Code among them, handle multi-step tasks and can plan approaches with less hand-holding than earlier AI coding assistants. On the second, speed alone is not what Anthropic credits: the organizations that see good results focus on building foundations rather than rushing deployment. Anthropic adds that teams that rush without proper planning run into resistance, inconsistent results and difficulty demonstrating value.